How many billed output tokens went to internal reasoning, which may have been summarized before the developer received it, is the kind of question that a per-category breakdown answers in the Claude Messages API. That breakdown is read-only and meant for observability; it does not replace `output_tokens`, the inclusive and authoritative figure used for billing. It is found in `MessageDeltaUsage` under `output_tokens_details`, whose value is either an `OutputTokensDetails` object or null.